**Where each step of a credit renewal happens with Claude**

An underwriter preparing a deal for committee has three kinds of work: testing ratios against policy, updating the model, and writing the memo. Policy testing comes first and belongs in a conversation with Claude in Claude Cowork. Changes to cells belong in Claude for Excel, with the underwriting workbook open. The writeup belongs in Claude for Word. Throughout this sequence, which Claude Academy teaches as its credit memo workflow, the person decides on the credit, and Claude supplies the spreads and ratio calculations.